Dmitri has inherited a ten-year-old codebase. When he asks a language model why a function looks the way it does, he first runs commands in the repository, copies the output and pastes it into the chat, over and over.

The Git server, a current official Model Context Protocol (MCP) reference server, removes that copying. MCP servers let language models securely access tools and data, and this one provides tools to read, search and manipulate Git repositories. It is Python-based, and the recommended way to run it is `uvx` with an exact version:

```bash
uvx mcp-server-git@2026.11.27
```

Dmitri should check PyPI for the current version and update the pin when a security fix comes out, keeping in mind that the pin does not cover dependencies. The code is in `src/git` of the `modelcontextprotocol/servers` repository.